Webhooks in Claude Managed Agents involve two pieces of work for the developer: registering an endpoint and verifying signatures. The signature scheme is HMAC, so the verification step is HMAC signature verification. Beyond endpoint registration and signatures, the webhooks feature has a set of supported event types and its own delivery semantics.